The ip-clause-review skill in the ip-legal plugin of Anthropic's claude-for-legal repository requires its review memo to name the approver. The name comes from the practice profile, the CLAUDE.md file that records the user's approval matrix. The skill's pre-delivery checklist words the item as: Approver named per practice profile, not "escalate to legal." The memo template has a matching line, "Approval needed from: [name, per practice profile]."